**Can Claude Managed Agents give me a typewriter effect, or does the agent's text only come in whole messages?**

Both are possible, and whole messages are the default. Without extra setup, the session event stream delivers assistant text as buffered `agent.message` events, and each one is emitted only once the model request that produced it has finished. The feature for a typewriter effect is called live previews. It sends pieces of the assistant's text while the model is still generating, so your client can render them as they come. You request previews on each stream connection with the `event_deltas[]` query parameter. The preview is provisional: the buffered `agent.message` still follows and remains the authoritative version of the text.